The `uprof_` ID of a Claude API user profile, which marks a request as belonging to a particular end customer, should always come from your own record of the customer who is signed in. Never read it from something the customer's client sends, because a customer could then supply another customer's ID and have requests attributed to the wrong user profile. Do the lookup and set the ID in one shared place. A gateway or an API client wrapper is a typical choice.